While profiling a busy Ruby service, Ren saw time going into two places before and around each Claude call: turning his classes and tool definitions into JSON schemas, and copying a large schema whenever a request was traced. He considered caching the schemas himself.

Upgrading is the first thing to try, because Anthropic Ruby SDK 2.18.0, released on 2026-12-07, included two performance improvements in those places. The schema code converted model classes (Ruby classes that the SDK turns into JSON schemas) and tools to JSON schemas faster. The tracing code stopped deep-copying the JSON schema of a structured-output request on every call.

The second improvement applies to tracing of structured-output requests, while the first applies to any model class or tool that the SDK converts. Ren can move to 2.18.0 or later and profile again before writing a cache.